Rafael rolled back a large rename in Claude Code with `/rewind`. The warning `Restored the code, but skipped N files` gave him a count, but it listed fewer paths than that number. He has started opening files one at a time to find the ones left unchanged.

Claude Code's debug log gives him the list. The order matters: he turns logging on first, then restores again.

1. In the session, he runs `/debug` to turn on debug logging.
2. He runs the `/rewind` code restore again.
3. He finds each skipped path in the debug log at `~/.claude/debug/<session-id>.txt`.

The warning itself points in the same direction, since its explanation ends with `Skipped files were left untouched — run with --debug for the paths.`